**Decision guide: choosing a coordinate method for a non-fillable PDF form**

FORMS.md, part of the pdf skill in the anthropics/skills repository, has Claude start on a non-fillable form by extracting its structure:

`python scripts/extract_form_structure.py <input.pdf> form_structure.json`

What comes back decides the method, and the method decides how fields.json, the file that lists each field's position and text, is written.

**Did the extraction find meaningful text labels?** If so, use Approach A (Structure-Based Coordinates). Take coordinates directly from form_structure.json and give each page's dimensions as `pdf_width` and `pdf_height`. Those key names signal that the boxes are in PDF coordinates.

**Is the PDF scanned or image-based, with no usable text labels?** One sign is that all text shows as "(cid:X)" patterns. In that case fall back to Approach B (Visual Estimation). Positions come from refined pixel measurements made by zoom analysis of the page images, and the page dimensions are written as `image_width` and `image_height`, which signal image coordinates.

**Did the extraction work for most fields but miss some?** FORMS.md lists three common cases:

- Circular checkboxes, because the script detects only square rectangles as checkboxes.
- Complex graphics, such as decorative elements or non-standard form controls.
- Faded or light-colored elements, which may not be extracted.

Fields that are visible in the page images but missing from form_structure.json are located by visual analysis under the Hybrid Approach, while the detected fields stay on Approach A. The visually estimated positions are then converted to PDF coordinates so that fields.json uses a single system.